**How do I check whether a product is ready for Wayfair or Amazon using Merchkit in Claude?**

The Merchkit plugin for Claude includes a channel readiness audit for this. A channel here is a place you sell, and Merchkit's Claude marketplace listing names Wayfair, Amazon and Google Shopping as examples, adding that it covers any channel you sell on. The audit shows exactly which attributes a product is missing for the channel in question and gives you the specific issues to fix. Among the plugin's tools are `list_channels` and `get_completeness`. You run the check in conversation with Claude once your Merchkit account is connected.